Wealthbox is a CRM (customer relationship management system) built for financial advisors and wealth management firms. The Wealthbox connector, listed in the Claude marketplace, brings Wealthbox data directly into Claude. Its listing summarizes the purpose as "Search, update, and manage Wealthbox data from inside Claude," so the records a firm keeps in the CRM can be found, changed and managed within Claude itself.